The Claude Code communications kit, published in the Claude Help Center, is a set of messages for rolling out Claude Code inside an organization. It has three parts, ordered as an admin will need them. Part 1 is the launch announcement in email and Slack formats, with swap-in variants for an executive-sponsored send and for pilot groups. Part 2 is a "tips and tricks" drip campaign of twenty ready-to-paste Slack/Teams posts. Part 3 is a quick-reference FAQ and link directory for the questions that come up most.